**A missing label and failed CMEK verification**

Verification of a Google Cloud KMS key for Claude's customer-managed encryption keys (CMEK) fails when the key lacks a label containing the Anthropic organization ID in lowercase. An existing key can receive it with the following command, which keeps the labels it already has:

```bash
gcloud kms keys update <your-key-name> \
  --project=<your-project-id> \
  --location=<region> \
  --keyring=<your-keyring-name> \
  --update-labels=anthropic-org-<ORGANIZATION_UUID>=true
```

The required label is `anthropic-org-<ORGANIZATION_UUID>`, set to `true`.